Say a tool draws a chart or fetches a document that Claude should receive as a result. Content blocks are the return form for that, and three kinds are available: image, document, and text. A plain string, by contrast, becomes just one text block. Before planning on multimodal output, look at the tool signature in the chosen language's SDK, because string versus content-block returns depend on it. These are the result forms of the SDK tool runner (beta), Anthropic's helper for automating the tool-use loop.